The Clips reference in the partner-built Zoom plugin for Claude includes a warning about scopes for the Zoom Clips API. It states that scope names are defined per operation and frequently use granular scope names. Because of this, the reference tells developers to check the Zoom API Hub page for each operation to find the exact scopes before implementation. Its endpoint tables list method, path, summary and operation ID.